**Tabbing through a form with computer use**

*Chatty beginner here! If the agent has to hop four fields ahead in a form, should I expect four separate keypress calls, or is there some shorthand my handler has to understand?*

There is a shorthand. The `key` member of the `computer_toolset_20260801` toolset has an optional `repeat` parameter, so four presses of Tab fit in one `tool_use` block:

```json
{
  "type": "tool_use",
  "id": "toolu_01Sb4g7TkY9wLu3pX6zM8eQc",
  "name": "key",
  "toolset_name": "computer",
  "input": { "text": "Tab", "repeat": 4 }
}
```

Your handler presses the key named in `text` as many times as `repeat` says. Values run from 1 to 100, and the default is 1 when the parameter is missing. A handler that ignores `repeat` would move one field instead of four.